`final` and `interim` are the CSS classes that the Zoom plugin's React `LiveTranscription` example assigns to captions, chosen by each entry's `isFinal` value. Every caption in this Zoom Video SDK for Web component shows the speaker's display name in bold, followed by the text. The `<style jsx>` block colors interim captions gray (`#888`) and italicizes them, which distinguishes them from final ones.

```typescript
<div 
  key={`${entry.timestamp}-${index}`}
  className={`transcription-entry ${entry.isFinal ? 'final' : 'interim'}`}
>
  <span className="speaker">{entry.displayName}:</span>
  <span className="text">{entry.text}</span>
</div>
```